Copy.ai, a go-to-market AI platform, uses Claude for brand voice adaptation and for research and fact-checking, according to Anthropic's case study. Brand voice adaptation means maintaining a consistent brand voice across various content types and authors. In research and fact-checking, Claude helps gather and incorporate relevant statistics and facts that substantiate content claims. Copy.ai was using the Claude 3 model family at the time of the case study.